**Runbook: a tool's schema changes while Claude conversations are running**

*Scope:* Claude API conversations on models with preserved thinking, where a change to `tools` can invalidate existing thinking, fail the prefix check and return a 400 error.

**Step 1. Find out whether the tool is still unreferenced.** If it was declared with `defer_loading: true` and no message or tool search result has referred to it, it is outside both Claude's context and the prefix check. Update its entry in `tools` directly. Once it has been referred to, that edit counts as a change, so continue to step 2.

**Step 2. Append the new definition.** Leave `tools` as sent, and add a system message after the newest user message:

```json
{
  "role": "system",
  "content": [
    {
      "type": "tool_addition",
      "tool": {
        "type": "tool_definition",
        "definition": {
          "name": "check_stock",
          "description": "Get the stock count for an item in a warehouse.",
          "input_schema": {
            "type": "object",
            "properties": {
              "sku": { "type": "string" },
              "warehouse": { "type": "string" }
            },
            "required": ["sku", "warehouse"]
          }
        }
      }
    }
  ]
}
```

**Step 3. Send the matching beta header.** An inline definition needs `inline-tools-2026-09-15`. The header `mid-conversation-tool-changes-2026-07-01` won't do here. It is an alternative only when you offer or withdraw a declared tool by name.

**Variant: a brand-new tool.** Step 2 applies unchanged. On a platform without `inline-tools-2026-09-15`, put the new tool last in `tools` with `defer_loading: true`, which isn't a change, and offer it by name using `mid-conversation-tool-changes-2026-07-01`.

**Variant: a late MCP server.** To connect one through the MCP connector, define its `mcp_toolset` in the `tool_addition` block. Pair `inline-tools-2026-09-15` with a second header, `mcp-client-2026-09-15` or `mcp-client-2026-11-21`, and confirm that your platform supports them.